**Decision guide: matching a missed click to its cause in Claude computer use**

Anthropic's May 13, 2026 guide to computer and browser use sorts click failures on the Claude 4.6 family (Opus 4.6, Sonnet 4.6, Haiku 4.5) and Claude Opus 4.7 by symptom.

**Consistent offset in one direction.** Suspect `display_width_px` / `display_height_px` (the declared coordinate space) differing from the image sent, silent downscaling of an oversized screenshot, or the image preceding the text. Match the dimensions exactly to the resized screenshot rather than the native resolution, pre-downscale to 1280x720 or use `compute_max_api_fit` (below), and move the instruction first.

**Right area, missed target.** The target may be a tiny checkbox, icon or toggle, a 4K+ capture may have lost detail in downscaling, or a forced non-native aspect ratio may have distorted it. Set `"enable_zoom": True` in the tool configuration for dense UIs so the model can inspect regions at higher resolution, capture at lower DPI or crop before downscaling, and keep the original aspect ratio.

**Wrong element entirely.** Look for an ambiguous instruction, similar-looking neighbors or a UI too complex for one instruction. Add position ("click the blue Submit button in the bottom-right of the form"), use smaller steps and describe the layout.

**Poor everywhere.** Screenshots exceed API limits, 4K+ captures are compressed extremely, or resolution is too low. Pre-downscale everything, try 1280x720, and switch to `compute_max_api_fit` if that is too lossy.

**Still unpredictable.** Log full transcripts and overlay predicted clicks on the original screenshots.

```python
import math

# 1568 for 4.6 family, 2576 for Opus 4.7
MAX_LONG_EDGE = 1568

# 1.15MP for 4.6 family, 3.75MP for Opus 4.7
MAX_PIXELS = 1_150_000

def compute_max_api_fit(native_w, native_h):
    """Compute the largest resolution that fits API limits
    while preserving aspect ratio."""
    aspect = native_w / native_h
    h_from_pixels = math.sqrt(MAX_PIXELS / aspect)
    w_from_pixels = h_from_pixels * aspect

    if native_w >= native_h:
        w = min(w_from_pixels, MAX_LONG_EDGE)
        h = w / aspect
    else:
        h = min(h_from_pixels, MAX_LONG_EDGE)
        w = h * aspect

    w = min(w, native_w)
    h = min(h, native_h)
    return int(w), int(h)
```